**How long to hold production traffic after switching buckets**

The developer of a recipe-planning app has just moved her Claude workspace onto a Google Cloud Storage bucket that her company owns. Her deploy script routes live users to the workspace the moment the change is saved, and she wants all of that traffic's safety data to land in the bucket.

The script needs two gates. She is using customer-owned storage in Enterprise Frontier Safeguards (EFS, in beta on Claude Platform), which keeps a workspace's Sealed Safety Data in the customer's bucket, and the change isn't immediate.

First, she sends test requests with no sensitive data and confirms that new objects arrive in the bucket. Second, she waits 10 more minutes, because Anthropic's servers don't all pick up the change at once. Until both steps are done, she sends only test requests, since the workspace's Sealed Safety Data might go to Anthropic-managed storage during that period.